Replies that arrive quickly enough but run up too large a bill point to a spending problem. The claude-api skill's `latency-optimize` workflow is aimed elsewhere, at shortening each completed task in a Claude application. For lower spend, the skill pairs it with a sibling workflow named `cost-optimize`, and the guide an agent follows for that work is `shared/cost-optimization.md`.